**My understanding is that Claude can handle email and OneDrive on a personal Microsoft account, but not Teams. Is that right, and what else is missing?**

That's right. Once you connect an Outlook.com, Hotmail, Live, or MSN account through Claude's Microsoft 365 connector, Claude can search your mail and files, draft email and send it, manage your calendar, and create or update files in OneDrive. Teams is one of four things that Anthropic's changelog says a personal account doesn't currently include. The other three are SharePoint, shared mailboxes, and inbox rules. So Claude can write and send a message from your Outlook account, but inbox rules are currently outside the connection.